**`upstream.tls.ca_file` and `upstream.tls.include_system_cas`**

These MCP Gateway fields control how the gateway validates TLS toward upstream servers in MCP Tunnels (private beta), which connects Claude to MCP servers in a private network. `upstream.tls.ca_file` supplies a CA bundle for validating upstream TLS and has no default. `upstream.tls.include_system_cas` makes the gateway trust the system CA bundle and defaults to `false`. When a route uses an `https://` URL, at least one of the two must be set.

```yaml
upstream:
  tls:
    include_system_cas: true
```